The `/analyze` skill in Anthropic's Data Analyst plugin specifies five parts for a formal report, its most comprehensive type of answer:

- An executive summary with key takeaways.
- A methodology section explaining the approach and data sources.
- Detailed findings with supporting evidence.
- Caveats, limitations and data quality notes.
- Recommendations and suggested next steps.